**Adding one label to a queued job without rewriting the others**

Priya runs the infrastructure for a logistics startup. Her team executes agent sessions in a self-hosted environment, and she wants to stamp one job with the name of the warehouse it serves. She worries that writing the new label will wipe the labels a colleague added earlier.

The Claude API's Update Work Item endpoint, which is in beta, fits this need. A work item is a unit of work in a self-hosted environment, and this endpoint changes its metadata with merge semantics, so her new key is merged into what is already there. The call is `POST /v1/environments/{environment_id}/work/{work_id}`, and both path parameters are strings.

```bash
curl https://api.anthropic.com/v1/environments/$ENVIRONMENT_ID/work/$WORK_ID \
    -H 'Content-Type: application/json' \
    -H 'anthropic-version: 2026-10-21' \
    -H 'anthropic-beta: managed-agents-2026-04-01' \
    -H "Authorization: Bearer $ANTHROPIC_API_KEY" \
    -d '{"metadata": {"warehouse": "rotterdam"}}'
```